**Subagent and compaction matchers in Claude Code hooks**

`SubagentStart` and `SubagentStop` are Claude Code hook events whose matcher filters on agent type. Both accept the same values: `general-purpose`, `Explore`, `Plan`, or the name of a custom agent. Subagents run tasks in isolated contexts. `PreCompact` and `PostCompact` use their matcher differently: it filters on what triggered compaction, and the values are `manual` and `auto`.